**Q: `artifact_public_browsing_enabled` vs `artifact_shared_browsing_enabled` in the Compliance API: what's the difference?**

The two types track different browsing settings for a Claude organization. `artifact_public_browsing_enabled` is logged when the setting that lets members browse public artifacts and their creators in Explore changes. `artifact_shared_browsing_enabled` is logged when the setting that lets members browse a list of the artifacts shared across the organization changes.

Each appears as an entry in the `updates` array of a `ClaudeOrganizationSettingsUpdated` activity returned by `GET /v1/compliance/activities`, with optional `previous_value` and `current_value` fields holding a boolean or null. If your question is about Explore, read the public browsing type. For the list of artifacts shared across your own organization, read the shared browsing type.